**Is there one idiom for "is this block text?" across Anthropic's Java, PHP and Ruby SDKs? I maintain all three.**

There isn't. All three loop over the content blocks of Claude's response, but each tests a block differently.

Java calls `block.text()` and acts only if a value is present:

```java
for (var block : message.content()) {
    block.text().ifPresent(textBlock -> IO.println(textBlock.text()));
}
```

PHP uses `instanceof` with `Anthropic\Messages\TextBlock` imported:

```php
foreach ($message->content as $block) {
    if ($block instanceof TextBlock) {
        echo $block->text . PHP_EOL;
    }
}
```

Ruby checks the class with `is_a?`:

```ruby
message.content.each do |block|
  puts block.text if block.is_a?(Anthropic::Models::TextBlock)
end
```

The collection is reached as `message.content()` in Java, `$message->content` in PHP and `message.content` in Ruby.